**Stateful sessions and the single ZDR exception**

Transcripts persist until they are deleted, because each session is a resource that holds state. This is how Claude Managed Agents (beta) treats session data, and the feature is marked as not eligible for zero data retention, abbreviated ZDR. Only one arrangement is carved out of that rule. It requires two conditions together: the Managed Agents deployment is self-hosted, and it falls under Legacy ZDR.